# Estimating the work: a task breakdown for leaving `cloud` in Managed Agents

A team moving a Claude Managed Agents (beta) agent from a `cloud` environment to a `self_hosted` one can size the project by listing what Anthropic did before and what the team must now build. In the self-hosted model a worker on the team's infrastructure executes the tools.

| Task | Before, in `cloud` | New work |
|---|---|---|
| Container | Anthropic manages lifecycle, hardening and networking | Manage all three; run non-root, use a read-only root filesystem, drop capabilities |
| Input files and repositories | Anthropic mounts `file` and `github_repository` resources | Send pointers in `sessions.create(metadata={...})`; the orchestrator fetches or clones before dispatch |
| Secrets | Vault `environment_variable` credentials | Move to MCP credentials or a host-side custom tool |
| Built-in tools | `agent_toolset_20260401` | The worker supplies them |
| Skills | Downloaded automatically | Fetched into `{workdir}/skills/` |

The input row cannot be postponed. A leftover `file` or `github_repository` resource returns a 400: "Environment env_... is a self-hosted environment. `resources` are not supported with self-hosted environments."

Secrets need a redesign. Vault `environment_variable` credentials depend on substitution at egress that Anthropic manages. A self-hosted sandbox's egress belongs to the developer, so this credential type is not yet supported there.

The tools task is a choice among three sources: the default set of `EnvironmentWorker` (the worker helper in the Python, TypeScript and Go SDKs), `beta_agent_toolset(env)`, or the fixed set that the `ant` CLI provides.

For skills, either `EnvironmentWorker` or `AgentToolContext` performs the download. Each one needs `client` and `session_id` to do it, so the task includes making sure both values are available.